# Self-check quiz: Compliance API local session transcripts

Local sessions run on users' machines, as with Cowork in Claude Desktop or Claude Code in an IDE extension. Claude Enterprise organizations can retrieve them through the Compliance API, with coverage of some products in beta. Try each question before reading its answer.

**1. Which request returns the conversation, and is it scrubbed of secrets?**
Send `GET https://api.anthropic.com/v1/compliance/apps/sessions/local/{session_id}/messages` with `x-api-key: $ANTHROPIC_COMPLIANCE_ACCESS_KEY` and `anthropic-version: 2026-10-21`. Nothing masks URLs, credentials, or personal data, so the output is sensitive.

**2. You fetched page one on Monday at 09:00 and page five on Monday at 22:00. Will the saved `next_page` cursor work on Tuesday at noon?**
No. Cursors expire 24 hours after the first page of the walk, here Tuesday at 09:00. The API answers 400 Bad Request and tells you to restart without `page`. The new walk reflects the current retention boundary.

**3. The transcript response shows `user.email_address` as `null`. Was the account deleted?**
You can't tell from this endpoint, where the field is always `null`. Match `user.id` against the list endpoint or `GET /v1/compliance/apps/sessions/local/{session_id}`.

**4. Which of these can appear: thinking blocks, tool definitions, MCP server configuration, `CLAUDE.md`, skill content?**
`CLAUDE.md` appears as ordinary user-role content. Skill content appears if the client sent it as message content, unmarked among other user text. The first three are absent.

**5. A user changed a session's cost-code tag an hour ago and has been idle since. Where is the new value?**
It isn't visible yet. `tags` mirrors the latest retained Claude API call, so it updates after the session's next call. The Activity Feed doesn't log the change, which leaves polling with overlapping `updated_at.gte` windows.